**Q: Is it possible to register a tool with the Claude API but hold its definition back until Claude actually needs it?**

Set this on the tool's definition:

```json
"defer_loading": true
```

The tool is then excluded from the initial system prompt. It loads on demand when tool search, provided by the server-side tool search tool (`tool_search_tool_regex_20251119` or `tool_search_tool_bm25_20251119`), returns a `tool_reference` for it.

A deferred tool can't also carry `cache_control`, so place prompt-cache breakpoints elsewhere. The wait tool (`wait_20261101`) doesn't accept `defer_loading` at all and triggers a 400 error. On the computer use and browser use toolsets, you set it per member inside `configs` instead of on the entry, and `mcp_toolset` handles it through the MCP toolset configuration.